When a project takes up the method of SpecSheriff, a Claude marketplace plugin for spec-anchored development, its repository needs setting up. That means git hooks, settings, a declaration of the plugin for every clone, and guidelines of the repository's own that name the owner. The skill in the plugin that handles this setup is spec-init.